`environment_variable` credentials in Claude Managed Agents vaults (beta) are substituted at egress, as the request leaves, and never inside the sandbox. Anything that processes the value locally sees only an opaque placeholder. A client that checks the credential's format at startup might reject it, and one that computes a request signature from the secret, AWS SigV4 for example, generates an invalid signature. The type suits clients that transmit the secret verbatim in an outbound request, in a header or body location that `injection_location` enables.